**Actions that a workspace ARN cannot grant**

In Claude Platform on AWS, a custom IAM statement can name one workspace as its resource by ARN. Some `aws-external-anthropic` actions fall outside such a statement, even when its action is a wildcard. The policy for per-customer isolation, which confines a role to a single workspace, shows the effect:

```json
{
  "Version": "2012-10-17",
  "Statement": [
    {
      "Effect": "Allow",
      "Action": "aws-external-anthropic:*",
      "Resource": "arn:aws:aws-external-anthropic:us-west-2:123456789012:workspace/wrkspc_01AbCdEf23GhIj"
    },
    {
      "Effect": "Allow",
      "Action": "aws-external-anthropic:CallWithBearerToken",
      "Resource": "*"
    }
  ]
}
```

*Account-scoped actions.* The wildcard matches `CreateWorkspace`, `ListWorkspaces`, the encryption key actions and the account-scoped telemetry destination actions, yet the ARN constraint removes them silently. A service account that must enumerate workspaces regains that ability through its own `Allow` for `ListWorkspaces` on `Resource: "*"`. Two related operations survive the filter. `UpdateWorkspace` lets the role attach an encryption key that is already registered to its workspace, and a role that knows a telemetry destination's ID can add its workspace to the destination or remove it.

*`CallWithBearerToken`.* This route-less action permits authentication with an API key. It has no workspace binding, so the second statement allows it on `"*"`. Roles that rely solely on AWS SigV4 omit the statement.

*`AssumeConsole`.* Opening the Claude Console depends on this action, which likewise binds to no workspace ARN. The isolation policy leaves it out, and a role limited to one workspace should not hold it. Other principals can receive it from `AnthropicFullAccess` through `aws-external-anthropic:*`, from `AnthropicLimitedAccess` under a condition, or from a custom policy that grants `aws-external-anthropic:AssumeConsole`.